**Telling blocked requests from uninspected ones under Inference hooks**

With Inference hooks, an organization's endpoint gives an allow or deny verdict on requests. Sometimes no verdict can be obtained, and if the configuration is set to fail open, the request proceeds uninspected. The Claude Compliance API activity feed records that case as `inference_hooks_request_failed_open`. When inspection does run and denies the request, blocking it, the feed uses `inference_hooks_request_denied` instead. Both values work in the `activity_types[]` filter of `GET /v1/compliance/activities`.